Weeks of time and several specialist reviewers can go into a review of clinical trial protocols. The work involves comparing protocols with endpoint definitions, eligibility criteria and regulatory guidance. That estimate is Anthropic's, and it introduces the case for piloting Claude on protocol analysis, with a human validating every finding, in the company's Enterprise AI Transformation Guide for Life Sciences.